An interactive fiction game trims old chapters out of its chat history. To keep long stories running on Claude Sonnet 5.6, the team sends the `thinking-binding-controls-2026-08-01` beta header and sets `prefix_mismatch_behavior` to `"drop_block"` inside `thinking.block_binding`. Now the developers want to know which reasoning the Claude API discarded, and whether they can leave things this way.

With that beta setting, the API removes each thinking block that fails the prefix check, which verifies that the system prompt, tools and earlier messages before a block are unchanged. The dropped blocks are listed in `input_transformations`, an array at the top level of the response. Logging that array shows the team which stories are affected.

The setting is a stopgap, since dropping blocks can raise output tokens. The lasting fix for the game is an append-only history that leaves earlier turns untouched.